**Review comments on a proposed Claude Code setup for a team moving to 2.1.282**

A developer proposed four items for a team on Claude Code 2.1.282 (September 24, 2026). The team uses a direct Anthropic API connection, and its managed settings contain `allowUnsandboxedCommands: false`.

**Item 1: set `CLAUDE_CODE_ENABLE_TELEMETRY` in the project's settings file.**
This will have no effect. Version 2.1.282 made project and local settings ignore OpenTelemetry variables that enable export, choose its endpoint, or capture content, and that includes `OTEL_LOG_*`. Moving it to local settings changes nothing. To confirm, run `claude doctor` or `/status`, or read the startup notice; that release made all three list telemetry variables from a project's settings files that were ignored or that switched telemetry off.

**Item 2: add the build command to `sandbox.excludedCommands` in project settings.**
Please drop this. Since 2.1.282, project and local entries in that list were ignored whenever managed settings or `--settings` set `allowUnsandboxedCommands: false`, which ours do. A managed `allowManagedDomainsOnly: true` would have the same result.

**Item 3: keep auto mode off the server-side classifier.**
Auto mode is a permission mode that relies on a classifier. Version 2.1.282 made the server-side classifier its default on a direct Anthropic API connection when telemetry is off. Anyone in that situation who wants to opt out needs this variable:

```
CLAUDE_CODE_AUTO_MODE_SERVER=0
```

**Item 4: shrink terminal windows so paragraphs are easier to read.**
A setting handles this. Version 2.1.282 added `maxProseWidth`, which limits how wide Claude's prose runs in wide terminals. Tables and code blocks still use the full width, which a narrower window would take away.